**Roughly how big do Inference hooks file frames get in practice? I'm sizing a reverse proxy.**

That depends on whether content is included. A file frame without content is small. A frame with content carries the file in base64 and is about a third larger than the file itself. Under the default file size limit of 30 MiB, plan for frames of about 40 MiB. A 15 MiB upload, by the same ratio, arrives as roughly 20 MiB.

Many servers ship with request body limits far below that, so look at the defaults of both the proxy and the application behind it. The ceiling for any Inference hooks frame is 64 MiB. File frames go only to Claude Enterprise organizations that have **Check files** on, and file checks are in beta.